Uploading data from Ruby through Anthropic's SDK gained two options on 2025-04-08: uploads could be streamed, and they could be in JSONL (JSON Lines, one JSON value per line). Encoding widened in the same release so that all valid JSON types were allowed, and JSONL support was added beyond uploads too. These changes made up part of the Anthropic Ruby SDK's 0.1.0-alpha.1 alpha release.